# Decision guide: matching a symptom to its cause in the Zoom Video SDK for Web

The partner-built Zoom plugin for Claude, in the anthropics/knowledge-work-plugins repository, carries a web reference for the Zoom Video SDK, which is used to build custom video apps in the browser. Its troubleshooting notes tie three common symptoms to specific causes.

**Does the console show a CORS error on the signature endpoint?** The signature is one of the values passed to `client.join(topic, signature, userName, password)`, and CORS is the browser's cross-origin policy. According to the reference, this error arises when a frontend served over HTTPS calls a backend served over HTTP, or when the backend is on a different origin. It lists three solutions:

1. Use an nginx proxy to the same origin, which is the recommended option.
2. Configure CORS on the backend with explicit origins.
3. Ensure that frontend and backend both use HTTPS.

A CORS error that names `log-external-gateway.zoom.us` is a separate matter. The reference calls those harmless, since they concern blocked telemetry requests and do not affect SDK functionality.

**Is video missing with no error at all?** This silent failure points to call order: `getMediaStream()` ran while `join()` was still incomplete. The fix is to follow the SDK lifecycle order exactly, requesting the stream only once the join has finished:

```javascript
await client.join(topic, signature, userName, password);
const stream = client.getMediaStream();
```

**Is the camera or microphone itself not working?** The listed causes lie with the browser and the device. The browser denied permission, some other app has the device in use, or no hardware is available.